**Question:** My plan for a cheaper Claude agent: read the transcripts, find which instructions the model really acts on, and delete the costly-looking ones. Sound?

**Answer:** Checking which instructions get followed is called an engagement census, and it doesn't locate cost by itself. In one prompt-cleanup experiment the census found a forced-reasoning ritual fully ignored, while a plan-file instruction was genuinely obeyed in 17 of 20 runs. Deleting all of that scaffolding, obeyed and ignored alike, saved nothing, since turn count and context growth bound the per-run cost. The takeaway goes beyond "models ignore dead text": even instructions that the model follows may not be where the cost lives. Measure cost on your eval after the deletion instead of inferring it from compliance.